**Two page-severity findings at once (On-Call Kit)**

"Two page-severity findings at once" is one of the paging-ladder cases in the ONCALL.md policy of Anthropic's On-Call Kit. Its default is two pages and two entries in `paging-log.md`, one for each finding serious enough to page. There is one exception: when correlation says the findings have one cause, a single page goes out naming both symptoms. The policy points to triage step 3b for this.